# The Board & Secretary interview, in order

Part 2B of the cold-start-interview skill, which sets up the corporate-legal plugin in Anthropic's claude-for-legal repository, lasts about 3–4 minutes if the Board & Secretary module is active. Everything it gathers is written to `## Board & Secretary` in the plugin config.

1. **Role and board.** Claude asks about the user's formal role, the board's size and composition, its committees, the board materials tool (Boardvantage, Diligent, BoardEffect, email or nothing formal), and the schedule of regular meetings.

2. **Practice.** Questions follow on minutes style, turnaround and approval, then on when written consents replace meetings and what limits apply.

3. **Seed minutes.** From uploaded prior minutes, Claude extracts section order, header and attendance formats, discussion depth (long-form narrative, action minutes or hybrid), exact resolution wording such as "RESOLVED, THAT" or "BE IT RESOLVED", exhibit references, signature blocks and recurring recitals. These become a `**Minutes template:**` block.

4. **Consents repository.** Claude asks where executed written consents are stored, whether in a folder path, a Google Drive folder, a SharePoint library or a Box folder. At runtime, /written-consent looks there for the closest prior consent and treats it as the substantive starting point, including resolution language already approved for that type of action. A user with no centralized repository uploads 3–5 prior consents for format learning instead, and the skill works without precedent search until a repository exists.

5. **Consent format.** Claude records the house resolution language, the WHEREAS / NOW, THEREFORE recital structure, the officer-delegation authorisation language, counterparts and electronic signature language if present, and the signature block format under `**Consents repository:**` and `**Consent format:**`.

6. **Annual governance cycle.** The last question covers yearly items the user manages: director elections, auditor ratification, equity plan approvals, say-on-pay if public, and annual board self-assessment.